# Briefing for security and IT teams: EDR sensors in Claude Cowork (beta)

**The visibility problem.** When Claude Cowork executes code, it does so in a virtual machine on the user's computer. The endpoint detection and response (EDR) sensor on that computer, the software that detects device activity for the security team, has no view into the virtual machine. A beta dated November 2, 2026 lets an organization run its EDR sensor inside it.

**What to expect from the sensor.**

| Question | Answer in the beta |
|---|---|
| Does the sensor report activity it detects in the virtual machine? | Yes |
| Where do the reports go? | To the tools the security team already uses |
| Does the sensor block that activity? | No |

Because the sensor reports without blocking, a detection tells the security team what happened, but the sensor itself doesn't stop the activity.

**Scope.** Coverage extends to local Cowork sessions in Claude Desktop, on macOS and on Windows. Eligible organizations are those on Team and Enterprise plans and those that use Claude through Amazon Bedrock, Google Cloud, or Microsoft Foundry.

**Who acts first.** IT starts the process. No software is installed until IT deploys a sensor from a supported vendor through MDM (mobile device management, the system for distributing software to managed computers). Before that deployment, the virtual machine has no EDR sensor in it, and the computer's own sensor still can't see the code that Cowork runs there.